# Three Example Scripts for Testing Slash Commands, Compared

The testing guide in the command-development skill of Anthropic's plugin-dev plugin (testing-strategies.md, in the claude-plugins-official repository) offers example shell scripts for checking Claude Code slash commands. The three below differ in what they inspect and in how strict they are.

| Script | Input | What it does |
|---|---|---|
| validate-command.sh | Command file path | Checks the file's structure |
| validate-frontmatter.sh | Command file path | Checks fields in the YAML frontmatter |
| test-command-arguments.sh | Command name | Prints argument test cases |

**validate-command.sh** rejects structural faults with exit status 1: a missing file, a name without the `.md` extension, or an empty file. Frontmatter is examined only if line one starts with `---`, and in that case anything other than exactly 2 `---` markers in the first 50 lines is also an error.

**validate-frontmatter.sh** begins by pulling out the frontmatter block:

```bash
FRONTMATTER=$(sed -n '/^---$/,/^---$/p' "$COMMAND_FILE" | sed '1d;$d')
```

An empty result is not treated as a failure. The script prints "No frontmatter to validate" and exits with status 0. It is also lenient about the `description` field. A description over 80 characters produces a warning that recommends fewer than 60 characters, and the script carries on without an error exit.

**test-command-arguments.sh** checks nothing automatically, because it never runs the slash command. Its output is a list of four test cases covering no arguments, a single argument, multiple arguments and special characters. Each case shows a command and an expected result and is marked "Manual test required", so a person has to run the cases in Claude Code.